Linked billing, which lets a developer's customers pay for Claude API usage through their own Claude organization, is part of Claude Platform OAuth. It therefore operates through an OAuth app that the developer registers for their product. Claude Platform OAuth is a Beta Service, meaning prerelease software provided under the developer's agreement with Anthropic. Its endpoints, parameters, and behavior can change during the beta, and it might not be suitable for production use.